**Troubleshooting: Claude doesn't seem to remember anything**

*Symptom:* A new conversation or Claude Cowork task shows no knowledge of earlier chats, although Claude's memory is supposed to carry context from chats into new conversations and Cowork tasks.

**Check the plan and app version.** Memory is on by default for Free, Pro, Max, and Ultra plans on the web, Claude Desktop, and Claude Mobile. On mobile, update to the latest version of the app.

**On Team or Enterprise, check the organization.** Owners decide whether memory is available at all. If it is turned off for the organization, a member cannot switch it on. Where it is available, the starting state depends on the organization's age. Most organizations created on or after October 31, 2026 (Pacific Time) start each member with memory on, unless that member had turned it off earlier with the same account. Older organizations leave it off until each member enables it.

**On Enterprise, check the role.** A member whose role is set to Custom needs memory included in one of their custom roles.

**Check the account toggle.** Open Settings > Your Claude, or Settings > Memory in the older Settings layout, and turn on Generate memory from chats. Take care if it is already on: clicking it to disable memory presents two options, Pause memory and Reset memory, and the reset is a permanent deletion.

**For Cowork, check where the session runs.** Chat and Cowork share one memory in both directions only when Cowork runs in the cloud. A Cowork session running locally on the computer doesn't use memory. Claude Duet, a research preview for Pro, Max, and Ultra plans, does use the same memory and adds to it.